A marketing director with no legal training runs a copy review himself and hopes for a green light. The marketing-claims-review skill in the product-legal plugin of Anthropic's claude-for-legal repository ends its summary with a "Ready to ship" verdict: Yes, With changes below, or No — rewrite needed.

Before "Yes", the skill tells Claude to read `## Who's using this` in the plugin's CLAUDE.md. If the Role is Non-lawyer, Claude is to explain that approving a claim for publication is a legal act and ask whether an attorney has reviewed it. Without an explicit yes, it may not issue "Ready to ship: Yes". If the answer is no, it generates a one-page brief covering the asset, claims, claim types, substantiation on file, flagged implied claims and three things to ask the attorney. The other two verdicts skip this gate, being review calls rather than approvals.